Enterprise Frontier Safeguards (EFS) can be offered to your own customers, and doing so changes which Access Transparency rules apply. Access Transparency is the record of each time someone at Anthropic views your data. The change holds on Claude Platform, on Claude Models on Google Cloud (Anthropic managed) and on Claude Platform on AWS, and it is limited to the organization that carries your customers' traffic.